A pull request at a pet-insurance comparison site copies a whole folder from GitHub into the release branch. The author explains that it came from Anthropic and already drives a browser for Claude.

The folder is `browser-toolset` in the anthropics/claude-quickstarts repository, at https://github.com/anthropics/claude-quickstarts/tree/main/browser-toolset. It holds an example driver, the component that operates the browser for the browser toolset, a beta class in the Python and TypeScript SDKs. The example exists in both languages and controls Chromium through the Chrome DevTools Protocol (CDP).

The reviewer is right to block the merge, because this example isn't production code. It serves as a reference for someone implementing a driver, which is an advanced case. For the release, the team should start from a provider's driver and write its own only if none fits.